**A plugin's tool displaces the wait tool**

A restaurant reservations assistant loads plugins mid-conversation. One plugin adds a waitlist tool named `wait` through a `tool_addition` block. Requests with slow booking confirmations then fail with `must leave the wait tool available after its last message`, and adding a reference to `wait` changes nothing.

In the Claude Messages API, a `tool_addition` block that defines a custom tool named `wait` replaces the wait tool that async tools need. Until that conflict is cleared, a later reference to `wait` doesn't bring the wait tool back.

The developer gives the custom tool another name, such as `join_waitlist`, in every block that defines it, and renames its earlier calls in `messages`. If Claude never called the waitlist tool, removing the block works instead. If a `tool_removal` block also withdrew the wait tool, it has to be added back as well.